"Claude with Google Cloud's Vertex AI" is a Claude Academy course that teaches how to use Claude through Google Cloud's Vertex AI. It runs through nine modules in this order: Accessing Claude with the API, Prompt evaluation, Prompt engineering techniques, Tool use with Claude, Retrieval Augmented Generation, Features of Claude, Model Context Protocol, Agents and workflows, and a Final assessment. The first eight are topic modules, and the last one holds the closing quiz.